**Staging should pick up our newest agent edits, production should stay put, and QA sometimes wants a tweaked prompt. Three agents in Claude Managed Agents?**

One agent covers all three, because the form of the `agent` field on session creation decides which configuration runs. Agents are versioned, and each form treats versions differently:

- Staging: a bare ID string such as `"agent_abc123"` follows the latest version.
- Production: `{type: "agent", id, version}` pins one specific version.
- QA: `{type: "agent_with_overrides", id, version?, ...}` changes `model`, `system`, `tools`, `mcp_servers` or `skills` for that one session, with `version` optional.

Be careful not to use the string shorthand in production, since new sessions created with it take whichever version is latest. QA's overrides affect only the session being created and leave the other sessions alone.